The `description` field in an Agent Skill's SKILL.md frontmatter must be non-empty, can hold at most 1,024 characters, and may not include XML tags. Its content must cover both what the skill does and when to use it, since the agent matches requests against this text. It is one of two required frontmatter fields, alongside `name`. Anthropic's example frontmatter shows the start of one:

```
---
name: brand-style-guidelines
description: Anthropic's official brand colors and typography…
---
```